**Q: Would swapping my access token for a key get me past the 404 when reading a message? We run EFS for our customers.**

Not if the message comes from a workspace that is or was linked to a user profile. Under Enterprise Frontier Safeguards (EFS), no key and no access token can read a message from such a workspace, and a past link counts the same as a current one.

A second limit is stated for access tokens: an access token can't read a message in the organization that carries your customers' traffic. In both situations the result is a 404 error, and retrying doesn't fix it. If you hold the bucket, look for the message's Transcript there. If your customer holds it, they review it.